# How to Attach Your Own AWS KMS Key to a Workspace on Claude Platform on AWS

A customer-managed encryption key (CMEK) encrypts the data stored for a Workspace with a key that the Workspace references through its `external_key_id` field. In general that field holds the ID of a key configuration created with the External Keys API. On Claude Platform on AWS, the value for an AWS KMS key is the key's ARN.

1. **Confirm that CMEK is enabled for your organization.** `external_key_id` cannot be set otherwise.

2. **Check the key's Region and account.** Your organization's own key must be a single-Region key, located in the same Region as the Workspace. A key outside the Workspace's AWS account can be attached only by updating an active Workspace, so it cannot be supplied in the `POST /v1/organizations/workspaces` request.

3. **Find the Workspace's `compartment_id`.** The `BetaWorkspace` object that Create Workspace returns includes this identifier of the Workspace's encryption compartment. For an AWS KMS key that isn't bound to a user profile, referencing it in the key-policy condition scopes the key to that compartment.

4. **Edit the key policy first.** Claude Platform on AWS has no separate validation value, unlike the key configuration required of other organizations. Your key is validated against the Workspace's own `compartment_id`. If the policy uses the compartment condition, add this value to it before attaching the key.

5. **Attach the key and read the response.** Validation happens at the moment of attachment, so a problem in the key policy comes back as an error on the very request that sets `external_key_id`.

Attachment is permanent: the field is write-once, and an attached key can be neither detached nor replaced.